Code that runs Claude Sonnet 4.6 with a manual thinking budget (`type: "enabled"` plus `budget_tokens`) and wants reasoning between tool calls relies on a Claude API beta header that functions on this model yet carries deprecated status. Both points hold at once: manual extended thinking on Claude Sonnet 4.6 interleaves when the header is present, and the header is deprecated for this model. The header in question is `interleaved-thinking-2025-05-14`.